**Sponsor duties in Anthropic's clinical-trial-protocol skill: what's on the list?**

Section 10.5 of the skill's guidance, Key Roles and Study Governance, gives the sponsor overall oversight of the study and its funding. The sponsor handles regulatory submissions, which cover the investigational new drug (IND) application or investigational device exemption (IDE), safety and annual reports, and amendments. Monitoring and quality assurance fall to the sponsor too, as does data management, including the electronic case report form (eCRF) and the database. The list continues with safety reporting, study supplies and site support. At closeout, the sponsor is responsible for the final report, results posting and archiving.